**`CLAUDE_RUNNER_FETCH_DEPTH`**

`CLAUDE_RUNNER_FETCH_DEPTH` sets the git fetch depth that the Claude Code self-hosted runner uses for fresh clones. Its default is `50`. Accepted values are a positive integer, or either `full` or `0` for a complete fetch. The runner, the process that executes Claude Code cloud sessions on your hosts, reads this setting from the environment only. Self-hosted environments are in public beta on Team and Enterprise plans.